Rule 4 of datapack-builder, a skill in Anthropic's Investment Banking plugin that builds financial data packs in Excel, concerns how years are stored. It directs Claude to use text format or a custom format for them, so that no comma gets inserted and a year does not turn into 2,024. The display forms it gives as examples are 2020, 2021, 2022, 2023A and 2024E, which include both plain years and years followed by a letter.